**Q: `claude update` prints `Checking for updates` and then sits there forever. `claude doctor` shows nothing and hangs too. Must be my internet, right?**

Look at your filesystem first. In Claude Code, these two symptoms share one fix: `claude update` hanging after `Checking for updates`, and `claude doctor` hanging with no output. The fix is to move the directory that sits at a shell config path.

A shell config path is a location where your shell's configuration file normally lives; `.zshrc` and `.bashrc` in your home folder are examples of shell config files. If a directory occupies such a path in place of a file, move that directory elsewhere.